At trade fairs, a maker of commercial coffee machines runs a kiosk that answers maintenance questions with Claude. During scripted demos the PHP backend should replay a prepared answer and never contact the API.

Middleware in the Anthropic PHP SDK handles this. A middleware wraps each HTTP request and receives `$next`, the closure that runs the remaining chain and sends the request. Returning a response without calling `$next` stops everything there: later middleware doesn't run and nothing is sent. Calling `$next` once forwards the request normally.

```php
use Anthropic\Middleware;
use Psr\Http\Message\RequestInterface;
use Psr\Http\Message\ResponseInterface;

final class DemoMiddleware implements Middleware
{
    public function __construct(
        private bool $demoMode,
        private ResponseInterface $prepared,
    ) {}

    public function handle(RequestInterface $request, \Closure $next): ResponseInterface
    {
        if ($this->demoMode) {
            return $this->prepared; // request is never sent
        }

        return $next($request); // forwarded once
    }
}
```

An instance goes into the client's `middleware` request option. A cached response can be returned the same way.